**Where Claude Security's patch files come from**

When a user of the Claude Security plugin for Claude Code receives patch products after a fix run, those files were rendered by a script from two ingredients. One ingredient is the raw diff output produced by git. The other is a hand-written working record whose author is the Security Lead agent. The record is named `patches.json`, and the renderer is `patch_artifacts.py`. Record and rendered products together make up everything the plugin's fix job writes.